**The Common Room Plugin for Claude: Scope and Grounding**

Common Room is a plugin listed in the Claude marketplace on claude.com. Its listing describes it as a way to turn Common Room into a "GTM copilot," where GTM stands for go-to-market, the work of reaching and selling to customers. The listing names three core jobs: researching accounts and contacts, preparing for calls, and drafting personalized outreach across email, LinkedIn, and phone.

The plugin's range extends past those three jobs. It can also build targeted prospect lists, generate weekly briefings for every upcoming call, and create strategic account plans. According to the listing, all of these outputs are grounded in real signal data, drawn from product usage, engagement, and intent signals. The stated result is that each output reflects what is actually happening in the user's accounts.

Two features show how signals enter the work. Account & Contact Research looks up any account or contact and returns buying signals, activity history, scores, CRM (customer relationship management) data, and enrichment from RoomieAI and Spark. Prospecting deals with lists instead of single lookups. It builds prospect lists by industry, size, location, or signal activity, and those lists can serve either of two purposes: finding net-new companies or surfacing warm contacts in existing accounts.

The two features therefore start from different places. Research begins with a particular account or contact, while Prospecting begins with criteria and produces a list of companies or people. Signals appear in both, as part of the picture that Research returns and as one of the four criteria that Prospecting can use.